An integrations developer has Claude Code sessions pull order data from a vendor's service. Lately each request to that vendor returns 401, again and again, and retrying changes nothing. The sessions sit behind the self-hosted Agent Proxy, and the credential for the vendor's host uses OAuth 2.0 client credentials, where a client secret is exchanged at a token URL.

Repeated 401s from a host with this kind of credential call for two checks. First, confirm that the Agent Proxy's machine reaches the token URL directly. A test from the developer's own computer doesn't answer that question, because the machine that matters is the proxy's. Second, confirm that the client secret is current, which is worth asking the vendor about if the secret was changed recently.